**HIPAA readiness and local session retention**

HIPAA readiness, when enabled for a Claude Enterprise organization, changes how long captured local session content is stored for the Compliance API. Local sessions are those that run on users' machines. Their content is stored for 30 days from capture. If the organization's custom conversation retention period is shorter than that, the custom period applies instead. The 6-year default does not apply in these organizations.